Lena builds a virtual classroom for a language school, and she wants her own page to show who is present in a lesson and highlight the person talking as it happens.

The partner-built Zoom plugin for Claude covers this in its guide "Retrieve Meeting Details and Subscribe to Events". It recommends the Zoom Meeting SDK, whose events are client-side, for in-meeting UI and participant views. The guide rates the SDK very low latency with low setup complexity, and its scope is meeting-specific: it delivers events only for the meeting that has been joined.

The custom meeting UI chain is `zoom-rest-api` → `zoom-meeting-sdk`, in three steps:

1. Get the meeting details.
2. Join the meeting.
3. Listen to SDK events.

Joining comes before listening because the events belong to the joined meeting, so Lena has no account-wide stream to sift through.